The upgrade at an elevator-maintenance company went through, yet the console still shows no review of its work-order agents' sessions. The startup log of the self-hosted Managed Agents server includes `could not be checked`.

That text, like `lacks privileges`, means that the database role used by the servers needs privileges on the new tables for risk detection, the feature that reviews sessions and flags high-risk ones.

This team deploys on Kubernetes, so it sets `migrate.grantTo` in its values file to the name of that role and applies the change.

A team that runs `cma-server migrate` by hand takes another route. It sets `CMA_STORE__MIGRATE_GRANT_TO` to the servers' role, runs the command as the role that owns the tables, and then restarts the servers.